`agentPushNotifEnabled`, the Claude Code key that lets Claude push notifications to your phone, takes a Boolean. It is valid in every settings file: user (`~/.claude/settings.json`), project (`.claude/settings.json`), local (`.claude/settings.local.json`), or the managed settings your organization deploys. Claude Code also reads a value that older versions left in `~/.claude.json`. The key is unset by default; Claude Code then uses the value saved to your account, or `false` when the account has none.

```json
{
  "agentPushNotifEnabled": true
}
```